A robotics lab has added a trial behavior to its in-house Model Context Protocol (MCP) client, something that no standard defines. Tomasz, the engineer responsible, has been telling server authors about it by email and wants the client to announce it by itself.

MCP 2026-07-28 has a place for this. `ClientCapabilities`, the object describing what a client may support, includes an optional `experimental` field for experimental, non-standard capabilities. Its type is `{ [key: string]: JSONObject }`, a map in which each key is a string and each value is a JSON object. Tomasz therefore adds one entry per trial capability and gives it an object as its value, not a bare `true` or a string. The key below is his own invented name:

```json
{
  "experimental": {
    "armPreview": {}
  }
}
```

A client with no such capabilities can leave the field out.